Fatima, a freelance developer, demos her Rust chatbot to a bakery owner. The tool server connects and lists its tools, but the first question returns an error instead of an answer. Her program is the client from the Rust version of the Model Context Protocol (MCP) "Build an MCP client" tutorial.

The error begins `Anthropic request failed with ...`, which comes from the call to the Anthropic Messages API. The client turns any non-success status into an error that includes the response body:

```rust
if !status.is_success() {
    bail!("Anthropic request failed with {status}: {body}");
}
```

Fatima should read past the status, because the body that follows names the cause, such as an invalid key or insufficient credits. The chat loop prints the error without terminating, so the session stays open.